A weather-briefing service uses Claude Models on Google Cloud (Anthropic managed). Its developer wants the request scheduler to learn its throughput ceilings from code, but the examples she has seen point at `https://api.anthropic.com` and use an Admin API key.

The Rate Limits API, part of the Claude Admin API, reports configured rate limits, and on Claude Models on Google Cloud (Anthropic managed) she can call the endpoints that read those limits. Two things change in her request. The base URL is that platform's own in place of `https://api.anthropic.com`, and the credentials are that platform's credentials in place of an Admin API key.

Her scheduler only needs to read values, so the read endpoints on that platform cover what she is building.